**Claude made several MCP calls in one reply. How do I match each output to the call that produced it?**

Join them on the ID. When Claude uses a tool through the MCP connector (beta), the Messages API response contains an `mcp_tool_use` block for the call and an `mcp_tool_result` block for its output. The result's `tool_use_id` repeats the call's `id`:

```json
{
  "type": "mcp_tool_use",
  "id": "mcptoolu_014Q35RayjACSWkSj4X2yov1",
  "name": "echo",
  "server_name": "example-mcp",
  "input": { "param1": "value1", "param2": "value2" }
}
```

```json
{
  "type": "mcp_tool_result",
  "tool_use_id": "mcptoolu_014Q35RayjACSWkSj4X2yov1",
  "is_error": false,
  "content": [{ "type": "text", "text": "Hello" }]
}
```

Build a lookup of calls keyed by `id`, then look up each result by its `tool_use_id`. Both halves arrive in the response itself.